A logistics analyst has generated her certificates and created a tunnel in the Claude Console, but when she sets up an agent, the tunnel is missing from the list. One step is left, and only she can do it.

In the `/create-docker-mcp-tunnel` command of the mcp-tunnels plugin (anthropics/claude-plugins-official), the user registers the certificate authority (CA) in the Console. She opens the tunnel detail page, scrolls to **Certificates**, chooses **Add certificate**, and uploads `data/ca.crt` from her deployment directory. Pasting the contents also works, and this prints them for copying:

```bash
cat data/ca.crt
```

Once a certificate is registered, the status of the Anthropic MCP tunnel flips to **Active**. The tunnel does not appear in the agent picker until then. The command instructs Claude to wait for her to confirm that the tunnel shows **Active** before continuing.